**We're laying out Google Cloud projects for three teams, each with its own self-hosted agent worker. One shared project keeps things tidy. Any catch?**

Yes, if the teams are supposed to be separated from one another. On Claude Models on Google Cloud (Anthropic managed), a Claude Managed Agents self-hosted worker needs `roles/claude.user` on the project, and that role spans all workspaces in it. Put three teams in one project and each team's worker holds a role covering the other two teams' workspaces.

The boundary that separates access is the project. Give each team that needs separate access a project of its own, and account for the consequence: a separate project also means a separate Anthropic organization. Three isolated teams therefore come to three projects and three organizations.